**Does every customer bucket need a brand-new workspace?**

*From an infrastructure lead:* I've been planning our rollout of Anthropic's Enterprise Frontier Safeguards (EFS) as though each bucket setup starts from zero. We're the platform here, offering EFS to the companies that build on us. Can we find what already exists?

*Expert:* You can. When a platform sets up customer buckets for EFS, it is able to look up buckets, and it can reuse a workspace that is already linked.

Keep track of who holds each bucket, since that decides later duties. When your platform holds a customer's bucket, your team reviews the Safety Cases. A customer holding their own bucket reviews their own Safety Cases, and you can't respond to those, although you remain their contact for Safety Cases.